An antitrust associate follows the Federal Trade Commission but finds the merger news he cares about buried among consumer cases. The Regulatory Source Catalog in the regulatory-legal plugin of Anthropic's claude-for-legal repository lists the FTC's main press release RSS feed, which needs no authentication and covers enforcement, rules, blog posts and settlements, along with narrower alternatives:

```
https://www.ftc.gov/feeds/press-release.xml
ftc.gov/feeds/press-release-consumer-protection.xml
press-release-competition.xml
ftc.gov/feeds/business-blog.xml
```

The second and third are sub-feeds by topic, and the last is the blog feed. For competition news alone, he can subscribe to `press-release-competition.xml` instead of the full feed. The FTC's feed hub is ftc.gov/news-events/stay-connected/ftc-rss-feeds. These addresses, offered as options for the reg-feed-watcher skill, were verified as of May 2026.